A marketing manager deleted a Claude project last week while tidying up, then realized it held campaign notes she still wanted. She asked Dmitri, the agency's Primary Owner, whether pulling a company-wide copy of the data today would bring it back.

It won't. Claude's organization data export, available to Primary Owners on Team and Enterprise plans, omits messages, files, and projects that were deleted before the export was started. The cause of the deletion makes no difference: content removed manually by an individual user is excluded, and so is content removed through enterprise retention settings. An export Dmitri initiates now comes after the deletion, so the project will be absent from it. When he wants messages or projects captured in an export, he has to start it before they are deleted.